**Q: My manager wants numbers showing whether Claude's PR reviews are paying off. What should I track, and where does the data come from?**

Track two leading indicators and one lagging indicator. The first leading indicator is time to first review, which should fall to minutes once Claude is reviewing pull requests. The second is the share of review comments resolved without a human touching the branch. Data for these is stored directly on Git.

The lagging indicator compares defects and vulnerabilities caught before merge against those that escape to production. You draw that comparison from two places: the PR history, where Claude's findings and fixes are logged, and your incident tracker.